"map" is the FDE App component for mapping how a company really runs, according to the plugin's listing in the Claude marketplace. The listing says it covers the company profile, tools and data architecture, roles, workflows and step-by-step SOPs (standard operating procedures), and interview plans. It also handles intake of transcripts, documents and exports.